**State the problem, then the goals, then the prohibitions**

A design prompt can follow three steps. First, it tells Claude plainly that its outputs drift toward the generic and "on distribution". Second, it lists where to put effort: typography, color and theme, motion, and backgrounds. Third, it spells out which generic AI-generated aesthetics to stay clear of. Anthropic's sample system prompt, presented with its frontend advice for Claude Opus 4.5 and Claude Opus 4.6, uses this order and wraps the whole text in `<frontend_aesthetics>` XML tags.